# How the hookify plugin works

Hookify is a plugin in Anthropic's GitHub repository anthropics/claude-plugins-official. It makes it easy to create custom hooks that prevent unwanted behaviors. Users do not edit `hooks.json` files. They write simple markdown configuration files, called rules, that define patterns to watch for.

The plugin separates the hooks from the rules. The hooks are generic, are installed by hookify, and run on four events:

- **PreToolUse** runs before any tool executes, such as Bash, Edit or Write.
- **PostToolUse** runs after a tool executes.
- **Stop** runs when Claude wants to stop working.
- **UserPromptSubmit** runs when the user submits a prompt.

These hooks read the files matching `.claude/hookify.*.local.md` and check whether any rule matches the current operation.

Each rule has its own file, named `.claude/hookify.{rule-name}.local.md`. YAML frontmatter at the top holds the settings, and a markdown message follows:

```markdown
---
name: warn-dangerous-rm
enabled: true
event: bash
pattern: rm\s+-rf
---

⚠️ **Dangerous rm command detected!**

This command could delete important files. Please verify the path.
```

Four key fields appear in the frontmatter. `name` is the rule's unique identifier, `enabled` is true or false, `event` names the kind of event the rule applies to, and `pattern` is the regex to match. The message body below the frontmatter is what Claude sees when the rule triggers.

This design explains why no restart is needed. The hookify hooks are already loaded and read the `.local.md` rule files dynamically, so a rule takes effect immediately, on the next tool use.